In the `call-list` skill of Anthropic's Small Business plugin, enrichment means using a connected Apollo or Clay account to supply company fit for leads that have no company on file. Because it is metered, the `lead-triage` skill asks once about the credit cost, and `call-list` tells Claude to pass that question through to the owner instead of answering it. If the lead-data connector is unreachable, or the owner declines the spend, company fit stays flat for those leads, and the output has to say so rather than present the order as fit-ranked.